The editorial-versus-substantive distinction used by the Model Context Protocol (MCP) Governance Working Group sorts changes to governance docs, and the editorial side is kept narrow on purpose. Editorial covers typos, clarifications, broken-link fixes and rewordings that leave the meaning intact. A change counts as substantive as soon as it alters what an existing rule means, what it covers, or to whom or when it applies.